A new paralegal joins a law firm on Monday, gets a Claude Enterprise seat, and has not yet been placed in any team whose members have a spending limit. Deepak, the firm's administrator, wants to know what number governs her usage in the meantime.

The answer in Claude Enterprise is the seat default limit. It sits underneath the group caps, which are the per-member limits that members of a group inherit, and it is the number a member gets before any group cap or per-member override has been set. A per-member override is an individual limit for one named person.

Deepak finds and sets the seat default limit under Spending defaults. That number is what the paralegal gets while no group cap or override covers her. Like every limit in Claude Enterprise, it cannot take usage past the organization ceiling, the monthly total for the whole firm.